One Claude API organization with zero data retention (ZDR) serves two products at a property-management company: a lease summarizer and a new tenant chat. The chat developer wants Anthropic to hold each conversation between turns. The summarizer's owner objects, fearing that this would strip ZDR from her calls too.

It would not. Message threads (`thread` on `/v1/messages`) do not affect an organization's use of other ZDR-eligible features, so the summarizer's standard Messages API calls remain eligible.

The chat's own data is different. Threads are not eligible for Legacy ZDR or for the beta Enterprise Frontier Safeguards (EFS) ZDR, and their contents are deleted no more than 1 hour after last use. If the chat runs async tools on a thread, the thread's retention covers those running calls as well. Some `thread` requests are also blocked under ZDR with a `400` `thread_unsupported_request` error.